**Direct lookup and atomic entries (MCP Skills extension)**

Direct lookup means retrieving a skill's entry by URI with `skills/get`. Servers implementing the MCP Skills extension (`io.modelcontextprotocol/skills`) MUST support it independently of listing, so it works whether or not the skill appears in `skills/list`. Each skill entry is also atomic. Its manifest, the list of the skill's files, MUST NOT be split across pages.